Birdwatchers dictate field notes into a sightings log, and the backend needs the species name as data. The developer's prompt to Claude Opus 5.6 ends with "reply only in JSON", and a regular expression trims whatever surrounds the braces.

Structured outputs replaces both tricks. This Messages API feature returns a response that follows a JSON schema, which the request carries in `output_config.format`. That object holds `"type": "json_schema"` and a `schema` field:

```json
{
  "output_config": {
    "format": {
      "type": "json_schema",
      "schema": {
        "type": "object",
        "properties": { "species": { "type": "string" } },
        "required": ["species"],
        "additionalProperties": false
      }
    }
  }
}
```

The reading side has one condition. If `stop_reason` is `end_turn`, the log takes the JSON from the last `text` block of the response. Any other stop reason can leave the JSON absent or unfinished, so the log shouldn't save a sighting from such a response without handling that case.